**Which database does self-hosted Claude Managed Agents want, and can I skip it for a quick trial? We have a PostgreSQL 15 instance lying around.**

That instance is too old, because the database for the server (`cma-server`) is PostgreSQL 16 or later.

Skipping the database is possible. Without one, the server keeps its data in memory, and a restart erases that data. Since the server is what stores agents, sessions, and each session's history, all of those disappear when the process restarts. That may be acceptable for a throwaway trial where you don't mind recreating everything. For anything that has to survive a restart, set up PostgreSQL 16 or a newer version first.